Saving a downloaded attachment under its original Word, PowerPoint, or PDF extension can mislabel the result. Some uploads of those types were kept by claude.ai as extracted text, and in that case the original document cannot be obtained from Anthropic's Compliance API. The text is what an integration receives for such a chat attachment when it calls the file content endpoint.